**Q: At what exact moment should a permission-gated custom tool start? Claude Managed Agents, async tools, Python SDK.**

Start it when the server echoes your confirmation, not when you send it. An `agent.custom_tool_use` event with `evaluated_permission` set to `ask` goes into a dictionary, `asked`, keyed by event ID, while a separate thread collects the decision and sends `user.tool_confirmation`. That event then comes back on the session stream. At that point, remove the call from `asked` and launch it only if `result` is `"allow"` and the call has no result yet. The set `closed` holds the IDs of calls that already have results, and `run` is your function that executes the tool.

```python
asked[event.id] = event  # on agent.custom_tool_use with "ask"

# later, in the event loop
if event.type == "user.tool_confirmation":
    call = asked.pop(event.tool_use_id, None)
    if call and event.result == "allow" and call.id not in closed:
        threading.Thread(target=run, args=(call,)).start()
```